An administrator supports a team that runs authorized offensive tests on interbank transfer infrastructure. Staff still log in to each tool separately, and he needs to know what to fix before requesting Claude's access tier for critical systems. That tier is Specialized Access in Anthropic's Cyber Verification Program (CVP), for organizations on Enterprise or the API. The organization must attest to everything Red Team Access requires: phishing-resistant multi-factor authentication, API keys replaced at least every seven days, company-domain accounts, organization-controlled devices, outbound network controls, and background checks. Two controls come on top: single sign-on and managed devices with malware protection. Controls are only part of qualifying, since the team must also show its authorization to test these systems, and Anthropic reviews every application in depth with the US government.